Over a year on one codebase, the notes that Claude Code keeps for Henrik had piled up. He suspected that the file had grown too big to load properly, and he had taken to checking its length by hand with `wc` every few weeks.

Claude Code can tell him directly. Auto memory's `MEMORY.md` file has a load limit of 200 lines or 25KB, and version 2.1.354, released December 21, 2026, added two signals for when the file is over it. One is a warning at start-up. The other is a line in the output of `/status`.

Henrik can stop counting manually. If he scrolls past the start-up message, running `/status` shows whether the file is over the limit. When it is, he trims `MEMORY.md` until it is back within both 200 lines and 25KB.